A pricing problem comparing two options and a question naming a capital city cost very different amounts of reasoning in a single test at default effort: 90–163 thinking tokens against 0–6. Multistep work gets a lengthy thinking block from Claude, and a plain factual question can get none. Behind the gap are the input's complexity and the prospect that reasoning improves the reply, the two things Claude weighs in adaptive thinking on Claude Platform.